`request_host` and `status` are the two fields to read in a `request completed` line of a Claude Enterprise MCP tunnel's proxy log. Use `request_host` to find the line with the connector's hostname, then read your MCP server's response in `status`. A `200` or `202` at the time of the request means that the tunnel works. A `401` before sign-in is normal. With no line for the call, or another status, find where the request failed.